**All I have is a marketplace's name, and I want to filter the plugin list by it. Where does the ID come from?**

List the marketplaces with the Claude Enterprise Plugins API's `GET /v1/organizations/plugin_marketplaces` and match on the name. A marketplace shows up even before it holds a plugin, so this also gives you an ID to upload into. The Python SDK fetches further pages automatically:

```python
client = anthropic.Anthropic()

marketplaces = client.organization.plugin_marketplaces.list(owner_type="organization")
for marketplace in marketplaces:
    if marketplace.name == "engineering-tools":
        print(marketplace.id)
```

With the ID, `GET /v1/organizations/plugin_marketplaces/{marketplace_id}` (`.retrieve(...)`) fetches that one marketplace. Both calls need `read:plugins`. The library marketplace is an exception: it appears only after something has first been created in it, in claude.ai or through the API.